**Trusted Tester Program and training**

The Trusted Tester Program is Anthropic's example of explicitly opting in to training. When someone with a consumer Claude account (Free, Pro or Max, including Claude Code used from such an account) joins it, Anthropic will use that person's chats and coding sessions, including to improve its models. Explicit opt-in of this kind is one of three conditions for such use. The other two are choosing to allow the data to improve Claude and having conversations flagged for safety review.